No tide-and-catch briefing reached a fishing-charter company's captains this morning. The briefing is a recurring job on Claude Managed Agents, and the developer needs two answers: what went wrong, and whether tomorrow's job will still be attempted.

Two webhooks supply them. `deployment_run.failed` fires when a scheduled run did not create a session. Fetch the deployment run identified by `data.deployment_run_id` and read `error.type` and `error.message` for the cause.

`deployment.paused` answers the second question. A deployment, meaning the scheduled job itself, pauses automatically when a scheduled run fails with a non-recoverable error: an archived subagent, or an archived or missing environment. Recoverable failures, including rate limits, do not auto-pause it. The same `deployment.paused` event also fires for a pause made by request, so read the run's error before assuming a fault. Manual runs emit no `deployment_run.*` events, so these failure notices concern scheduled runs.